Dmitri, a Global Administrator at a manufacturing company, has just selected Accept on the Microsoft permissions screen for the Claude add-in in Outlook. His browser leaves the Microsoft page and lands on an address he did not type, and he wonders what was passed along with that jump.

What he saw is the normal end of Microsoft Graph admin consent for Claude for Outlook, the one-time, tenant-wide grant that lets the add-in read mail and calendar data. The consent link names its destination in this parameter:

```
redirect_uri=https://pivot.claude.ai/auth/callback
```

The redirect to `pivot.claude.ai` after consent carries only the consent outcome. It never carries a token or an authorization code. If Dmitri wants to see this for himself, the contents of the redirect can be verified in a network capture. The grant he gave is already in effect, since consent applies immediately.